**Review comments: an invoice tool that was moved to the beta client for no reason**

A teammate wanted a `get_invoice` tool to support programmatic tool calling and to ship with sample inputs. Their branch, written against the Anthropic Go SDK, began by switching the Claude API call to `client.Beta.Messages.New` and left a note to find the right beta header. The review went as follows.

**Comment 1: revert the client change.** Neither feature is reached through the beta namespace, and no header is needed. Both are plain fields on `anthropic.ToolParam`: `AllowedCallers` for programmatic tool calling and `InputExamples` for sample inputs.

**Comment 2: fix the example type.** The branch kept its samples as JSON text in a `[]string`. `InputExamples` is a `[]map[string]any`, so each sample is a map from property name to value. The slice of strings on this struct is `AllowedCallers`.

**Comment 3: add the code execution tool.** A tool that sets `AllowedCallers` is declared beside `CodeExecutionTool20260120Param`. The corrected list follows the standard two-entry pattern:

```go
Tools: []anthropic.ToolUnionParam{
    {OfCodeExecutionTool20260120: &anthropic.CodeExecutionTool20260120Param{}},
    {OfTool: &anthropic.ToolParam{
        Name:        "get_invoice",
        Description: anthropic.String("Fetch an invoice by number. Returns it as JSON."),
        InputSchema: anthropic.ToolInputSchemaParam{
            Properties: map[string]any{"invoice_no": map[string]any{"type": "string"}},
            Required:   []string{"invoice_no"},
        },
        AllowedCallers: []string{"code_execution_20260120"},
        InputExamples:  []map[string]any{{"invoice_no": "INV-204"}},
    }},
},
```

**Comment 4: handle the block the response will contain.** When a call to `get_invoice` is pending, it is returned as a `ToolUseBlock`, so the handler needs a case for that type. The request that answers the call must also pass the container id, or the API rejects it.